Claude tool use, in which the model requests an operation and code runs it, is the wrong choice in three situations. First, the model can answer from training alone, as with summarization, translation or general-knowledge questions. Second, the interaction is one-shot Q&A with no side effects, so a tool has nothing to run. Third, the response is trivial and tool-calling latency would dominate it, since each call adds at least one round trip.